**Q: My plan is to poll `updated_at` on each Claude API user profile and refresh our cached statuses only when it moves. Will that catch everything?**

It will miss some changes. The `updated_at` field is an RFC 3339 timestamp, such as `2026-03-15T10:00:00Z`, of when the user profile was last modified. It normally also updates shortly after Anthropic gives the profile an approval or withdraws one. Other changes to the statuses that Anthropic reports do not always update it, so an unchanged timestamp does not prove that your cached values are current. Read the status itself, for example `programs.cyber.status` for the Cyber Verification Program or `programs.efs.status` for Enterprise Frontier Safeguards. For those two, retrieve the profile with no user-profiles beta header.